A craft brewery's lone developer has a habit from other Docker projects: when the disk warning appears, prune the volumes and move on. Today the warning comes from the machine that hosts the batch-planning agent, and brewers have several sessions open.

With self-hosted Claude Managed Agents on Docker Compose, don't prune volumes, because a prune can delete the files of live sessions. Use the product's own cleanup, which removes the volumes of sessions that are archived or past the idle limit:

```bash
docker compose exec sandbox cma-clean-workspaces now
```

Run it from the directory that holds `docker-compose.yml`. Copy any needed files out beforehand, since the deletion is permanent.

This cleanup is meant for a disk that's low but still has room. If the disk is already full, use the manual full-disk recovery instead: stop a dispensable session's container, delete its volume, and restart PostgreSQL.